The clinical-trial-protocol skill's FDA protocol template, in Anthropic's anthropics/healthcare repository, has example text on a Certificate of Confidentiality, to be used if applicable. It says the certificate, issued by the National Institutes of Health (NIH), allows the investigator and others with access to research records to refuse to disclose identifying information on research participation in any civil, criminal, administrative, legislative or other proceeding, whether federal, state or local. According to the example text, such certificates help achieve research objectives and promote participation in studies by helping assure participants of confidentiality and privacy.